**How do you score research answers that are lists? Exact string matching seems hopeless.**

The Claude Cookbook's agentic search harness scores DeepSearchQA-style questions with a model-as-judge F1 grader, meaning another Claude model (`claude-opus-4-6`) evaluates the answer. The judge sees three things: the question, the gold (reference) answer, and the text extracted from the agent's `<result>` tag. It reports which gold items were found and which extra items appeared that aren't in the gold set. Precision, recall and F1 are then computed from that report. In the Python harness, one helper call does the work:

```python
grade = grade_response(client, GRADER_MODEL, SAMPLE_QUESTIONS[0], result["text"])
print(f"precision : {grade['precision']:.2f}")
print(f"recall : {grade['recall']:.2f}")
print(f"F1 : {grade['f1']:.2f}")
```